**Surely Claude Code sees `acme-corp/plugins` and `acme-corp/plugins` on `main` as one marketplace? It's the same repo.**

For the `strictKnownMarketplaces` allowlist in managed settings, they are two different sources. Exact matching includes the optional `ref` and `path` fields, so Claude Code distinguishes the first object below from each of the other two:

```json
{ "source": "github", "repo": "acme-corp/plugins" }
{ "source": "github", "repo": "acme-corp/plugins", "ref": "main" }
{ "source": "github", "repo": "acme-corp/plugins", "path": ".claude-plugin/marketplace.json" }
```

If your allowlist holds only the first, a user's addition that sets `"ref": "main"` doesn't match it, and neither does one that sets that `path`. It works the same way in reverse: an entry with the extra field doesn't match the bare source. List each form you want users to be able to add.